Microsoft Foundry's hosting option determines how many models offer interleaved thinking, the reasoning that Claude performs between tool calls, through the Messages API. Hosted on Anthropic, it lists 17 models as Available and 2 in beta (Claude Opus 4.5 and Claude Haiku 4.5). Hosted on Azure, the counts are 7 Available and 1 in beta (Claude Haiku 4.5). The beta models need the deprecated extended thinking together with the beta.